Before his first session with Claude, a principal looking at a division that a larger company wants to sell wonders what information he should have ready. The `dd-checklist` skill, from the private-equity plugin in Anthropic's anthropics/financial-services repository, answers this in its first step, which tells Claude to ask the user for five things.

The first is the target company: its name, sector and business model. The second is the deal type, which is one of platform acquisition, add-on, growth equity, recap or carve-out; his deal would be a carve-out. The third is deal size and complexity, which determines the depth of diligence. The fourth is key concerns, meaning any known issues to prioritize, such as customer concentration, regulatory or environmental matters. The last is the timeline: when the LOI (letter of intent) or the close is targeted.